**Profile of a code channel in Claude Tag**

*Definition.* A code channel is a Slack channel that was started from another channel, which is called its parent. Several rules of the Claude Tag API (beta, Claude Enterprise organizations only) treat it differently from an ordinary channel.

*Inheritance.* An ordinary channel inherits from its workspace and then from the organization's Slack defaults. A code channel gains a level between itself and the workspace, the parent, for as long as that parent is a public channel in the same workspace. Only two settings come down from it: the instructions and the environment. A model or guest policy stored on the parent doesn't reach the code channel.

*Instructions.* Read the code channel with `include_inherited=true`, and the instructions entry in `sources` is a list of each level that supplies text, with the broadest at the front. If all four levels contribute, the types run in this order:

1. `slack_default`
2. `slack_workspace`
3. `slack_parent_channel`
4. `slack_channel`

When nobody has written instructions, the list is empty. A read of stored values can name only the code channel itself.

*A limit of that list.* It gives the order of the contributors, but it doesn't mark where the parent's text stops and the code channel's begins. To see only what the parent wrote, read the parent's stored values. The text in the Slack defaults is visible in claude.ai.

*Replies.* The reply mode `{"type": "mention_only"}` normally has Claude reply when a person @-mentions it, or without a mention in a thread that it's already part of. In a code channel the exception is wider: Claude also replies to a person's messages that carry no mention, so this mode won't keep it quiet there.